Admin console delivery of Claude Code managed settings is a client-side control, and it has known gaps. On a device the organization doesn't manage, an engineer can work around it. The settings are bypassed when Claude Code is configured for a third-party provider such as Amazon Bedrock or Google Cloud's Agent Platform. Claude Code can also apply its locally cached console settings at startup, so an edit to that cache can hold until the next successful fetch. Delivering the file through MDM to enrolled devices gives stronger enforcement.